# Looking Beneath the Headline Numbers: Segments and Margins

The earnings update workflow in the earnings-analysis skill, shipped with the earnings-reviewer agent plugin in Anthropic's financial-services repository, budgets 2-3 hours for Phase 2, Analysis, which spans Steps 5-11. That phase moves from beat/miss analysis through segment/geographic/product, margin and guidance analysis, and ends by updating the financial model, updating valuation and price target, and assessing rating impact. Phase 3, Chart Generation, is the single Step 12 and is allotted 1-2 hours.

Steps 6 and 7 break the quarter's totals into their parts. Step 6 examines performance along four dimensions: business segment, if the company has more than one; geography, such as North America, Europe or China; product category; and channel, such as retail, wholesale or e-commerce. The analysis names what outperformed expectations and what underperformed, describes trends against prior quarters, and records management's commentary on the outlook for each area.

Step 7 turns to profitability. It asks whether gross margin rose or fell and why, then asks the same of operating margin. It identifies the key drivers among pricing, mix, costs and leverage, and closes with the outlook going forward.

The chart phase extends this view over time with four required trend charts, each covering the last 8-12 quarters. A line chart traces gross, EBIT (earnings before interest and taxes) and net margin to show their trajectory. A multi-line chart follows whichever operating metrics are relevant, for example customer count, ARPU (average revenue per user) or units sold. Two bar charts complete the group. One shows quarterly revenue, with the beat or miss versus estimates marked and the current quarter highlighted. The other shows quarterly earnings per share on both an adjusted and a GAAP basis, again with the beat or miss.